Tomasz keeps a spreadsheet of every project space that his agency retires, copying details by hand. He wants to fill the columns from the API reply and needs the field names.

Archive Workspace in the Claude API (`POST /v1/organizations/workspaces/{workspace_id}/archive`) replies with a Workspace object. The example object has eleven fields: `id`, `archived_at`, `compartment_id`, `created_at`, `data_residency`, `display_color`, `external_key_id`, `name`, `tags`, `type` and `user_profile_id`.

Three of them carry a recognizable prefix in that example, as this excerpt shows:

```json
{
  "id": "wrkspc_01AbCdEfGhJkLmNpQrStUvWx",
  "external_key_id": "ekey_01SDCCSbTxrXDpWc1phhtcfK",
  "user_profile_id": "uprof_01SDCCSbTxrXDpWc1phhtcfK"
}
```

So `wrkspc_` begins the Workspace ID, `ekey_` the external key ID and `uprof_` the user profile ID. Tomasz maps `id`, `name`, `created_at` and `archived_at` to his columns.